When a new Claude Managed Agents (beta) session should have async tools turned on, the choice is written into its creation params. A Rust developer builds `SessionCreateParams` from the agent and environment IDs, then adds an `.async_tools(...)` call whose argument comes from the `enabled()` constructor of `BetaManagedAgentsSessionAsyncToolsParams`.

```rust
use anthropic::types::beta::sessions::{
    BetaManagedAgentsSessionAsyncToolsParams, SessionCreateParams,
};

let params = SessionCreateParams::builder()
    .agent(&agent_id)
    .environment_id(&environment_id)
    .build()
    .async_tools(BetaManagedAgentsSessionAsyncToolsParams::enabled());
let session = client.beta().sessions().create(params).await?;
```